**Q: Who decides, or at least tells me, whether Claude Opus 5.6 can run under ZDR on Claude Platform on AWS? And what if the answer is no?**

Ask your Anthropic account representative whether your organization qualifies. The question arises because Claude Opus 5.6 is a Covered Model, and Covered Models require 30-day data retention unless an organization qualifies to use them under Zero Data Retention (ZDR). Having a ZDR arrangement doesn't settle it, since the arrangement might not apply to every model.

If you don't qualify, you have two paths. Keep the workloads that need ZDR on a model without the 30-day retention requirement, or look at the other ways to use a Covered Model.